**Reusing my NewUserMessage helper in an MCP connector call**

*All my Go code builds turns with `anthropic.NewUserMessage(anthropic.NewTextBlock(...))`. Now that I'm adding the Claude API's MCP connector, can those helpers stay as they are?*

For this request you need the beta counterparts. The MCP connector is a beta feature, and its request in the Anthropic Go SDK uses beta types from top to bottom: the params struct is `anthropic.BetaMessageNewParams`, `Tools` is a `[]anthropic.BetaToolUnionParam`, and `Messages` is a `[]anthropic.BetaMessageParam`. The constructors change with them, to `NewBetaUserMessage` and `NewBetaTextBlock`:

```go
Messages: []anthropic.BetaMessageParam{
    anthropic.NewBetaUserMessage(anthropic.NewBetaTextBlock("List my open tickets")),
},
```

Pass the finished params to `client.Beta.Messages.New`, with `anthropic.AnthropicBetaMCPClient2025_11_20` in `Betas`, the server in `MCPServers`, and a `BetaMCPToolsetParam` in `Tools` that names the same server.